**Rendering a new event type in the road trip planner**

A developer who wants another session event type to show up in the chat should extend the existing fold instead of writing a separate mapping. History at first paint and live streaming state already share that one rendering path, and the project's `CLAUDE.md` lists keeping it that way as an invariant. In the road trip planner quickstart of anthropics/claude-quickstarts, the fold is in `src/lib/transcript.ts`.